The owner of a 3D-printing quote service has put a makerspace on hold over unpaid invoices and wants Claude Platform's record to show it. The makerspace's trial tag should go too.

That record is the makerspace's user profile, created for it as an end customer. A hold you decide on yourself goes in `external_user_details.account_status`. It is separate from `enforcement_status`, which Anthropic sets to report its own restrictions and bans; including that field in an update returns a `400`. With the Python SDK:

```python
client = anthropic.Anthropic()

profile = client.user_profiles.update(
    profile_id,
    external_user_details={"account_status": "suspended"},
    metadata={"trial_cohort": ""},
)
```

Here `profile_id` holds the stored `uprof_` ID. The call replaces the account status with `suspended`, and the empty string deletes the `trial_cohort` key from `metadata`. Fields and keys that weren't sent keep their values.